**Q: So I'm playing with the email-agent demo and want alerts about certain emails. Should my listener just ping me whenever a sender matches, or is there a better flow?**

The listener-creator skill in the email-agent demo of Anthropic's claude-agent-sdk-demos repository describes two relevant patterns for listeners, the TypeScript files that react to email events.

Its preferred AI-Powered pattern has four steps: apply a basic filter on sender or type, call an AI agent for classification, act on the AI result, and notify if the email is important. The skill recommends this for most listeners.

The Simple Notification pattern filters by sender only, notifies, and optionally stars or labels the email. The skill says to use it sparingly, and only when the trigger is purely identity-based, as in "notify me about ALL emails from X".